**Two entries, one in use**

A Claude Enterprise MCP tunnel shows two unrevoked certificate authorities (CAs), and the operator's list of CAs in use names only one of them. The unlisted one is the candidate for revocation. Had both been listed, neither would be touched. Accuracy matters because revoking a CA that an install depends on fails its requests immediately, and they keep failing until the CA is replaced or added back by an Owner. An Owner or Primary Owner makes the comparison under **Certificates**. Research preview tunnels need at least release 3.0.0.